An insurance software vendor sorts employees into engineering and support groups across its connected Claude and Claude Console organizations. With the old login service disconnected, Ivan has to attach the new one and make sure each person lands in the right group.

This is the sixth step of switching identity providers (IdPs). Ivan follows the single sign-on (SSO) setup steps for the new IdP and configures provisioning with JIT (automatic approval) or SCIM (directory sync), enabling group mappings if needed. The goal is to have all users assigned in the new IdP with the correct groups for all connected Claude and/or Console organizations.

If SCIM is in use, he can click "Manage SCIM" after setup to verify which users have synced to the directory and confirm that they're associated with the correct groups. If SSO was required before the switch, he turns that requirement back on after testing the new connection.